`cache_read_input_tokens` and `cache_creation_input_tokens` are Claude API usage fields that show whether prompt caching works. On a warmed-up agent loop, `cache_read_input_tokens` should dominate regular `input_tokens`, and `cache_creation_input_tokens` should be roughly one turn's worth, not the whole conversation. Verify caching from these numbers instead of from code review, and repeat the verification after every change to how the prompt is assembled.